Whether an organization regards agentic coding as a strategic priority or as an incremental productivity tool in 2026 is expected to decide its position. The strategic group is predicted to define what becomes possible, while the incremental group is predicted to find itself competing in a game whose rules have changed. This is a forecast, made by Anthropic in its 2026 Agentic Coding Trends Report.